# Troubleshooting: the API rejects a request with a computer or browser toolset

**Applies to:** Messages API requests that declare `computer_toolset_20260801` or `browser_toolset_20260801`. These are client toolsets, single `tools` entries that expand into a fixed list of member tools run by your application.

**Symptom:** The request is rejected, typically right after a setting was copied over from another tool.

**An unsupported property is on the entry.** Look for `strict: true` or `input_examples` and remove them. In `allowed_callers`, a code execution caller is refused because toolsets have no programmatic tool calling. Each of these produces `invalid_request_error`.

**`tool_choice` forces the toolset.** A `tool_choice` of type `tool` can name neither the toolset nor one of its members. Switch to `auto`, `any` or `none`.

**A streaming header is present.** The beta header `fine-grained-tool-streaming-2025-05-14` triggers `invalid_request_error`. Streaming still works without it, and every member's `input` comes through whole in one `input_json_delta`.

**Names collide.** The same toolset can't be declared twice. A tool called `computer` can't accompany `computer_toolset_20260801`, and a tool called `browser` can't accompany `browser_toolset_20260801`. Having both toolsets in one request is valid and is not the cause.

**`configs` is malformed.** The `configs` object adjusts individual members and is keyed by member name. Three mistakes lead to rejection:

- a key that isn't a real member name;
- a field other than `enabled` or `defer_loading` in a member's value;
- settings that disable every member, in which case the fix is to leave the whole entry out of `tools`.

An empty `{}` for a member is harmless. It means the same as omitting the member or restating its default.